**Checking a key setup before relying on JSON schemas**

Before an application depends on schema-driven responses from Claude's `/v1/messages` endpoint, look at the data arrangement, the key and the model. When the arrangement is EFS ZDR (Enterprise Frontier Safeguards zero data retention, currently in beta) and the key is customer-managed, requests to Claude Fable and Claude Mythos models can't use that capability, because the key disables it. The capability that gets turned off is structured outputs.